**Q: When the clinical-trial-protocol skill has finished everything, what does its last message tell me?**

The full workflow of the clinical-trial-protocol skill, in Anthropic's anthropics/healthcare repository, ends with a final summary. It states the intervention name, its type (device or drug) and its indication, followed by the protocol details: design, sample size, endpoints and duration. It lists all completed steps, gives the location of the final protocol file, `waypoints/protocol_complete.md`, and lists the waypoint files, where the skill stored its working data. The summary also carries disclaimers that an FDA Pre-Submission, biostatistician review and IRB (institutional review board) approval are required. A thank-you message closes it.